**Voice compared with tone in the Brand Voice plugin**

The brand-voice-enforcement skill, part of the Brand Voice plugin that Tribe AI built for Claude Cowork, separates two ideas under the name "voice constant, tone flexes".

| | Voice | Tone |
|---|---|---|
| Behaviour | The brand's personality, constant across all content | Adapts by content type and audience |
| Taken from the guidelines | "We Are / We Are Not" attributes, terminology, messaging framework, value propositions | The tone-by-context matrix |
| What Claude is told to do | Apply it consistently, use approved terms and reject prohibited ones | Set formality, energy and technical depth |

Each tone dimension answers one question. Formality asks how formal or casual the piece should be. Energy asks how much urgency or enthusiasm it should carry. Technical depth asks how detailed or accessible it should be. A proposal and a social post can therefore differ on these dimensions while sharing the same personality, approved terminology and value propositions.

Two reference files support the distinction. The first, `references/voice-constant-tone-flexes.md`, explains the "voice constant, tone flexes" mental model, the structure of the "We Are / We Are Not" table and the tone-by-context matrix. The second, `references/before-after-examples.md`, gives before/after content examples for each content type to show enforcement in practice.